Suppose the Anthropic account team has just confirmed that Google enrolled a platform's project. Three things remain before the first request goes out. The platform turns on a Google service, enables the models it will call, and then lets 15 minutes pass. The service is `aiplatform.googleapis.com`, and the models are enabled in Model Garden. This sequence finishes enrollment in Enterprise Frontier Safeguards (EFS), the beta feature that keeps retained prompts and responses in the platform's own bucket on Claude Models on Google Cloud (Google managed).